**When Claude Code cancels a SessionStart hook in a cloud session**

After 600 seconds, Claude Code cancels a SessionStart hook of the `command` type that is still running in an Anthropic-hosted cloud session. A hook that needs a different allowance can declare its own number of seconds in the `timeout` field of its entry. A hook can also be exempt from enforcement altogether, which is the case when it runs with `async: true`.